When a small dependency earns a poor OpenSSF Scorecard result, possibly because nobody is actively maintaining it, Anthropic's advice is to stop relying on it. The alternative it asks teams to consider is having an LLM (large language model) write fresh code that reimplements the functionality the project actually uses. OpenSSF Scorecard is an automated tool that rates dependencies and helps identify unmaintained packages. Anthropic calls this replacement practice "AI vendoring" in its guidance "Preparing your security program for AI-accelerated offense."